**User-side events on the Managed Agents stream**

Four user-side event types are among those on the session event stream of Managed Agents in the beta Claude API. `BetaManagedAgentsUserMessageEvent` is a user message in the session conversation. `BetaManagedAgentsUserInterruptEvent` pauses agent execution and returns control to the user. `user.tool_confirmation` approves or denies a pending tool execution. `user.custom_tool_result` is sent by the client and provides the result of running a custom tool.